A member's `tool_use` block, for the computer use and browser use client toolsets in the Claude Messages API, carries the member name in `name` and either `computer` or `browser` in `toolset_name`. Its `input` holds that member's parameters and has no `action` field. Your application should dispatch on `toolset_name` and `name` together. The name alone is not enough, because a custom tool might share a member's name and the two toolsets share names such as `screenshot`.